Fernando Mehta spent an afternoon writing custom instructions for his studio's support channel in Claude Tag, the Claude integration for Slack. Opening the channel's page the next morning, he sees this notice: "These settings aren't applied while Claude Tag is disabled. They're saved and will take effect once it's enabled." He starts copying his instructions into a text file in case they vanish.

The backup is unnecessary. Whenever a workspace's or channel's page says its settings aren't applied, everything entered there is kept.

For this particular notice on the Team plan, the fix is to go to **Claude's access > Channels > Slack** and turn on **Respond in channels**, at the top of the **General** tab.